Validating more hypotheses for less cost and time became possible at Rakuten once its agents could work for hours at a stretch. Staff stopped dividing work into well-defined chunks and instead stated the objective or end state they wanted, leaving the agent to choose the tasks. This description of Rakuten's work with Claude Managed Agents came from its General Manager of AI for Business, Yusuke Kaji, who named the shift with the phrase "we delegate goals, not tasks" and called it the biggest change.